Older Claude API code that marked the final block of `document.source.content` or `tool_result.content` for caching kept working after May 1, 2025, because the API shifted that marker up to the parent block on its own. Code that marked any other nested block was rejected with a validation error. The required location for cache control from that date was the parent `content` block of `tool_result` and `document.source`.